Invalid TOML emitted near control characters and a crash on a leading control character were two behaviors that a quarantined native translator discovered on its own in the upstream Python toml library. They were classified as defects for porting purposes, and the ruling was to keep them: the TypeScript port copies each bug exactly, tags it BUG(port), and leaves any fix until parity is reached. In Run 1 of the Claude Code Migration Kit, that ruling became amendment A2.1 of the rulebook.